Respiro is an iOS app for science-backed stress management, created by Kostiantyn Vlasenko. It detects stress signals from a user's personal devices in real time and then steps in with a guided mindful breathing exercise at the moments when the user needs it most. Box breathing is one such exercise. Before an interview with Anthropic, published May 1, 2026, Vlasenko said the app noticed his nervousness and suggested a short box breathing session.